Tomás copied a half-finished config snippet from a colleague's notes. It names the Google Cloud project but nothing else, and he wonders whether that is enough to point his company's Claude apps gateway at Claude Models on Google Cloud (Anthropic managed), the Claude API that Anthropic operates and that you reach through your own project.

It is not enough. An upstream, meaning an inference destination in `gateway.yaml`, with provider `anthropicGoogleCloud` requires two identifiers. `project_id` is the ID of the Google Cloud project where the service was set up. `workspace_id` is the ID beginning with `wrkspc_`, which Tomás can look up in the Claude Console. The complete entry looks like this:

```yaml
upstreams:
  - provider: anthropicGoogleCloud
    project_id: example-prod
    workspace_id: wrkspc_01ABCDEFGHIJKLMN
    auth: {}
```

He replaces both example values with his own, and confirms that the gateway replicas run Claude Code v2.1.307 or later.